**`ui/resourceUri` filtering (TypeScript Agent SDK)**

`ui/resourceUri`, the older top-level spelling of `ui.resourceUri` in an MCP tool's `_meta`, reaches a TypeScript Agent SDK application only when it is a string that starts with `ui://` and is at most 4,096 characters long. Claude Code drops it otherwise. If Claude Code ends up with neither a `ui` member nor a `ui/resourceUri` string to send, the tool's entry in the `tools` array of `McpServerStatus` has no `_meta` at all. `_meta` requires Agent SDK v0.3.280 or later.